**Giving NuGet and Gradle their settings inside the sandbox**

To hand Gradle its properties in a Windows sandbox, set them as `ORG_GRADLE_PROJECT_<name>` variables or pass them with `-P`; using `GRADLE_USER_HOME` would relocate the caches along with `gradle.properties`. To hand NuGet its configuration, use `--configfile` or place a `NuGet.Config` in the project or a directory above it. These manual steps are needed because neither tool has a variable naming just its user file, so the Anthropic Sandbox Runtime's `windowsProfileReadEnv` (Windows alpha) returns none for either.